**My script will list tag keys, look up project IDs in the Analytics API, and then write tags to claude.ai projects. I assumed `write:project_tags` alone covers that on a Claude Enterprise Admin key. Correct?**

It doesn't. That workflow uses three scopes on the Enterprise Admin API key:

| Scope | Needed for |
|---|---|
| `read:project_tags` | `GET` requests to the project tag endpoints |
| `write:project_tags` | `POST` requests to the project tag endpoints |
| `read:analytics` | Getting project IDs from the Analytics API |

The third applies only when project IDs come from the Analytics API, as yours do. Project tags are in beta for Claude Enterprise. Ask your primary owner for all three scopes when the key is created, since an Admin API key can't gain a scope afterward.